**Decision guide: where to send finished Claude Design work**

Claude Design, Anthropic's product for creating designs with Claude, offers two ways out of its canvas: a file export, or a connector that sends the work to another app. The connector list includes Adobe, Base44, Canva, Gamma, Lovable, Miro, Replit, Vercel, and Wix. The descriptions of partner connections below are the partners' own claims.

**If a file is enough,** export to PDF, PowerPoint, or HTML.

**If the design should become an app or live product:**
- Replit said its Claude Design MCP integration lets builders design on-brand apps in Claude Design, then build, refine, and ship them in Replit.
- Lovable said ideas can be brought to life inside Lovable as production-ready applications.
- Vercel said a polished, on-brand interface can be pushed straight to Vercel to ship.
- Wix said Claude Design connects to Wix Headless, which gives designers a straight path to Wix's backend infrastructure.

**If the work is creative or marketing material,** Adobe described two routes. The Adobe for creativity connector takes social posts, presentations, flyers and more from a concept started in Claude to a finished piece in Adobe Express. Marketers can use Adobe Experience Manager and Adobe Journey Optimizer to turn a Claude Design idea into a personalized, on-brand website or email campaign.

**If the design needs further editing or team input:**
- Gamma said anything designed in Claude can move straight into Gamma, fully editable.
- Miro said a concept can land early on its shared canvas, where the whole team can refine and build on it.
- Canva said users turn an initial Claude Design prompt into real, usable work inside Canva's AI and design platform.